**Q: A code reviewer flagged the literal key in my Claude client constructor. Doesn't the TypeScript SDK need the key passed in to authenticate?**

It doesn't, and the reviewer is right that keys should not be hardcoded. The Claude API TypeScript client finds credentials on its own when you call the constructor with no arguments. It picks up the `ANTHROPIC_API_KEY` environment variable, or `ANTHROPIC_AUTH_TOKEN`, or a profile from `ant auth login`. For local development, this default is the preferred form.

```typescript
const client = new Anthropic();
```

An `apiKey` option does exist, written `new Anthropic({ apiKey: "your-api-key" })`. Reserve it for cases where your code must inject one specific key.